**Can the user's follow-up ride along with the tool output?**

That depends on who made the call. For a regular client-side tool call on the Claude API, text may follow the tool results in the same message. If the call came from a script that Claude is running and is still waiting for its result, the message may hold nothing except `tool_result` blocks, and putting the text last does not help. Calls of the second kind come from programmatic tool calling, which runs on the code execution tool at version `code_execution_20260120` or later.